The sole maintainer of a book club's Flutter app has upgraded its video library. Members use text messages and recordings during meetings but nothing else, and she wants to know what final testing remains before she ships.

The fifth and last step of the upgrade checklist for the Flutter Zoom Video SDK answers her. It appears on the Version Drift page of the partner-built Zoom plugin for Claude in anthropics/knowledge-work-plugins: "Re-run smoke tests for chat/share/recording/transcription if used."

Smoke tests are quick checks that a feature basically works. The step names four features, which are chat, share, recording and transcription, and it is conditional on the app using them. For the book club app, she re-runs the smoke tests for chat and recording and can skip share and transcription. The plugin's page warns that the Flutter wrapper, native SDKs and docs can drift independently, and this step closes its checklist for upgrades.